**Staging and production clusters have an identical OIDC issuer URL. Can I merge both sets of signing keys into one inline issuer for Anthropic federation?**

Keep them apart. In Workload Identity Federation (WIF) for the Claude API, a federation issuer in `inline` mode holds a pasted JWKS, the key set Anthropic uses to validate token signatures. Such an issuer should be scoped to one Kubernetes cluster. When several clusters share an issuer URL, register each cluster's JWKS as its own federation issuer, and bind federation rules to that issuer only.

In your case, run this against each cluster:

```bash
kubectl get --raw /openid/v1/jwks
```

Create one issuer from staging's `keys` array and a second from production's. Then set `issuer_id` on the staging rules to the staging issuer's `fdis_...` ID, and on the production rules to production's.